Marta runs a small online shop for hand-dyed yarn and pays for advertising on several sites. She would like to look after that advertising by typing requests in a conversation, and she also wants to see what larger yarn companies put in their ads.

The AdWhispr Ads & Marketing Agent covers both wishes. It is a plugin in the Claude marketplace, found at claude.com/marketplace/plugins/adwhispr-ads-marketing-agent, where the page offers an "Add to Claude" link. Its listing describes the job in one sentence: "Launch, manage and optimize your own ad accounts from chat, and research any brand's ads." The two halves have different scopes. Launching, managing and optimizing apply to accounts that belong to the user, which for Marta means her shop's accounts. Research applies to any brand, so the larger companies' ads fall within it.